**History and live view for one subagent**

Teachers using a lesson-planning platform can open a tab for the subagent that writes quiz questions. The developer needs that tab to show what the subagent did earlier and also to update while it works. His first version downloads everything in the session and filters by hand.

Claude Managed Agents (beta) gives each subagent in a multiagent session its own event stream, called a session thread, and offers two ways of reading it:

```http
GET /v1/sessions/{session_id}/threads/{thread_id}/events
GET /v1/sessions/{session_id}/threads/{thread_id}/stream
```

The first, ListThreadEvents, returns that thread's past events in pages, which suits the history. The second, StreamThreadEvents, delivers the thread over SSE (server-sent events), which suits the live part. Both requests carry `anthropic-beta: managed-agents-2026-04-01`, an `anthropic-version` header and an API key. In Python and TypeScript the methods are `client.beta.sessions.threads.events.list` and `client.beta.sessions.threads.events.stream`.